**Claude Code: Open Walkthrough** is a VS Code command that starts a guided tour of the Claude Code extension inside the editor. You run it from the Command Palette, which opens with `Cmd+Shift+P` on Mac and with `Ctrl+Shift+P` on Windows and Linux. Once the palette is open, choose the command by that name to begin the tour.